Being a Claude Enterprise organization is the condition for adding Users to RBAC Groups through the Claude API. An organization of any other type cannot use the beta endpoint for that job, Add RBAC Group Member. The limit is not particular to this single endpoint. It applies to the whole set that the endpoint belongs to, the RBAC Groups API, which is offered only to Claude Enterprise organizations.